Ahmed's Claude Code mod lets designers choose an export size. He has been faking it with one button per size and would prefer a proper dropdown.

The `Select` element is the dropdown for mods, and it draws in the terminal, the Desktop app, and VS Code. Its choices go in `options`, a list that must hold at least one choice and whose values must be unique. When the user picks one, Claude Code calls `onSelect(value)` in the mod's module.

```javascript
Select({
  key: 'size',
  options: [{ value: 'sm', label: 'Small' }, { value: 'lg', label: 'Large' }],
  onSelect: setSize,
})
```

`setSize` is Ahmed's own function, and he gets `Select` from `$.ui.resolve(e)` inside his `ui.render` hook. The `key` prop is required on every `Select`. If he later builds the list from data, he has to make sure it is never empty and never repeats a `value`.